`environment_key=` (`environmentKey` in TypeScript) is the `EnvironmentWorker` option that takes the `sk-ant-oat01-...` key of a Claude Managed Agents self-hosted environment. `EnvironmentWorker` is the SDK helper that polls for work and executes tools. The identical value must also authenticate the SDK client through `auth_token=` (`authToken`). In Python, with the worker's other arguments elided:

```python
environment_key = os.environ["ANTHROPIC_ENVIRONMENT_KEY"]
async with AsyncAnthropic(auth_token=environment_key) as client:
    worker = EnvironmentWorker(..., environment_key=environment_key)
```